When adding a cache marker to a tool that is defined inside a Claude API system message, choose exactly one of two spots: the `tool_addition` block itself or the tool definition that it wraps. Marking both is not allowed, and a definition with `defer_loading: true` must not carry the marker at all. These rules apply to tools defined by value in the `inline-tools-2026-09-15` beta, and the marker in question is the `cache_control` field.